After an acquisition, Beatriz's company has two self-hosted GitHub instances. A colleague linked the first one to Claude Code months ago, and Beatriz, an Owner of the Claude organization, has to link the second. She has been clicking through settings looking for a **Connect** button.

Claude Code's guided setup for GitHub Enterprise Server (GHES), available for Team and Enterprise plans, starts here:

1. Open **Organization settings > Git providers** and find the GitHub Enterprise section.
2. Click **Connect**, or **Add instance** if an instance is already connected.
3. Select **Set up automatically**.

Since one GHES instance is already connected in Beatriz's organization, the button she needs is **Add instance**. Besides the Owner or Primary Owner role, she needs permission to create GitHub Apps on the second instance to finish the setup.